Whether the `gke` DNS setting is needed in the `cma-sandboxes` values file depends on how your Google Kubernetes Engine cluster does DNS. This top-level key of the Claude Managed Agents (beta) Helm chart is required on Autopilot clusters and, by default, on new Standard clusters. Only kube-dns without NodeLocal DNSCache can go without it. Omitting it on a new Standard cluster with the default setup doesn't break the install, yet the sandboxes can't resolve hostnames.